A ski resort's snow-report generator comes with a Makefile that calls `ant`, Anthropic's command-line tool for the Claude API. Its maintainer wants those calls to use his browser sign-in from `ant auth login` and ignore an outdated key exported in his shell. His workaround blanks the key:

```sh
ANTHROPIC_API_KEY="" ant models list
```

That line cannot reach the login profile, the saved sign-in on disk. `ant` picks credentials in a fixed order, and an empty `ANTHROPIC_API_KEY` still wins its slot in that order, so the request authenticates with an empty key.

The variable has to be unset. `env -u` does that for a single command and leaves the rest of the shell alone:

```sh
env -u ANTHROPIC_API_KEY -u ANTHROPIC_AUTH_TOKEN ant models list
```

Both variables are removed because a stale value in either one overrides the profile.